**Q: In the document-critique playground, a suggestion for "Line 10" attaches to line 10 and nothing else, right?**

Not quite, because the match is fuzzy. The document-critique template of the playground plugin, in Anthropic's claude-plugins-official repository, parses each suggestion's `lineRef` (its line reference string) with the regex `/Line[s]?\s*(\d+)/`. That captures the first line number, and any document line within two lines of it counts as a match.

```javascript
const suggestion = state.suggestions.find(s => {
  const match = s.lineRef.match(/Line[s]?\s*(\d+)/);
  if (match) {
    const targetLine = parseInt(match[1]);
    return Math.abs(targetLine - lineNum) <= 2; // fuzzy match nearby lines
  }
  return false;
});
```

"Line 10" therefore matches lines 8 through 12. For a range such as "Lines 17-24", only 17 is captured, so the match covers lines 15 through 19.